Switching the `resumption-2026-10-08` beta header on or off changes whether a turn can be resumed on Claude Models on Google Cloud (Google managed), but one gap on that platform stays the same in both cases. Although `thread` is among the fields that a resuming request can generally change in Resumable Messages, the feature behind it isn't offered here. A design for this platform has to do without message threads, with Resumable Messages enabled or not.